The amendment-history skill in Anthropic's claude-for-legal commercial-legal plugin supplies set wording for Mode 2, its provision trace, when the traced clause was never amended after the base agreement. Claude is to state: "This provision has not been modified by any amendment. Original language controls. §[X.X], base agreement, [date]." The placeholders are filled with the clause's section number and the date of the base agreement.